Jonas chained two checks into one script that runs before Claude Code executes a shell command. The first check approves the command and prints JSON with a `permissionDecision` of `"allow"`. The second ends the script with status 2. He expected the approval to win, but the command never runs.

His script is a `PreToolUse` hook, which fires before a tool call, and exit code 2 is a blocking error. When such a hook exits 2 and also prints JSON that passes schema validation, Claude Code still reads the fields, but they can't lift the block. The tool call stays blocked whether the JSON returns `"allow"` or `continue: false`.

For an approval to take effect, Jonas has to print the JSON and exit 0, keeping exit 2 for the commands he wants stopped. Other events can differ: on `Stop` and `SubagentStop`, `continue: false` takes precedence over exit code 2.